Two scripts at a slide-deck generator fetch the same client record by the same ID, yet only one shows whether Anthropic accepted the client's application. The other script runs through a shared wrapper that adds a beta to every call. The record is a Claude API user profile, and the client is an end customer that applied directly to Anthropic for zero data retention (ZDR) on Covered Models.

The wrapper is the first thing to inspect. Some betas whose names begin with `user-profiles-` leave the approval status out of the response, so a status check should send none of them. In Python, the plain retrieval is the right call:

```python
client = anthropic.Anthropic()

profile = client.user_profiles.retrieve(profile_id)

print(profile.programs)
```

If the status is still absent without the beta, the client's requests stay in the workspace with 30-day retention.